Anthropic's "Evals for AI Agents" webinar lists three things that viewers will learn about evals, or evaluations. The first is why single-turn evals miss most of what goes wrong in an AI agent, along with what to measure instead. The second is how to build a first eval set from real production failures. The third is how to decide quickly whether a new model release is worth adopting for a product.